**Readiness checklist: credentials and infrastructure for Claude Managed Agents in Java**

Before a Claude Managed Agents rollout on the Anthropic Java SDK, check each item against the installed version. Credentials appear at two levels: the options by which the SDK client authenticates, and the credential features that belong to Managed Agents.

**Client authentication**

- [ ] Workload Identity Federation, interactive OAuth or auth profiles are in use. All three were added in 2.28.0 (2026-05-04).
- [ ] Headers are set through the environment. This support was also part of 2.28.0.
- [ ] The OIDC federation token exchange targets a workspace. Version 2.29.0 (2026-05-05) allowed that.

**Where agents run**

- [ ] Agents use self-hosted sandboxes. Support and the accompanying sandbox helpers came in 2.33.0 (2026-05-19).
- [ ] The rollout uses Managed Agents deployments, which were added in 2.40.0 (2026-06-09).

**Managed Agents credentials**

- [ ] Environment variable credentials are needed. They shipped with deployments in 2.40.0. They are a separate addition from setting headers through the environment in 2.28.0.
- [ ] Vault credential injection scoping is needed. It was added in 2.47.0 (2026-06-30).

**Operations**

- [ ] The service listens for agent and deployment webhook events. These arrived in 2.47.0, three weeks after deployments themselves, so 2.40.0 has deployments without them.
- [ ] The service uses event delta streaming, agent overrides or reverse pagination. Version 2.47.0 added all three.

The installed version should be at least the highest one among the ticked items. With every box ticked, that is 2.47.0. With only federation and self-hosted sandboxes ticked, it is 2.33.0.